Guessing from names has worked so far: an internal launcher page at a fintech company treats any Claude organization with "API" in its name as a developer account. Then someone creates "API Marketing Team" and the links go wrong.

The Compliance API's List organizations response states the kind directly in `organization_type`. The value `claude_platform` means a Claude Console organization. The values `claude_enterprise` and `claude_team` mean claude.ai organizations on the Enterprise and Team plans. Any other kind, such as a claude.ai organization on another plan, has `null`.

Anthropic can add values, so an unrecognized one should be handled the same way as `null`. In plain Python, a lookup with a default covers both cases:

```python
LABELS = {
    "claude_platform": "Claude Console",
    "claude_enterprise": "claude.ai Enterprise",
    "claude_team": "claude.ai Team",
}
label = LABELS.get(org["organization_type"], "Other")
```